**Can a storage fix wait until Monday?**

Friday afternoon, an infrastructure cleanup at a bike-share company cuts Anthropic's write access to the team's bucket. The rider help chat built on Claude keeps answering, so someone proposes leaving the repair for after the weekend.

The workspace runs Enterprise Frontier Safeguards (EFS, in beta), and the bucket receives Sealed Safety Data: prompts, responses, and model reasoning encrypted in Anthropic's format. When Anthropic can't write that data, requests to the workspace continue through a grace period of up to 24 hours. Once it ends, Anthropic might refuse them. This applies to Amazon S3 and Google Cloud Storage buckets alike.

Waiting until Monday would run past that window and could take the chat down on Saturday. The team should restore access now and tell its Anthropic account team about the failure right away, since data that never reaches the bucket is eventually deleted.